A new end customer who is already known to be eligible can have their user profile created and marked at once, whether the platform is offering Enterprise Frontier Safeguards (EFS) or zero data retention (ZDR), because both use identical additions. With an SDK or the CLI, this goes through the beta create method, with the beta passed to it. The create request needs `policy_attestations` (spelled `PolicyAttestations` in C# and Go, and `policyAttestations` in Java and PHP) together with the beta named `platform-efs-attestation-2026-11-05`.